A timeout or a 5xx error can leave it unclear whether a new credential reached a Claude Tag Bundle. Resending the request settles the question, since a 409 response comes back if the credential was stored. This retry behavior belongs to Create Bundle Credential, the endpoint in Anthropic's beta organization API at `POST /v1/organizations/claude_tag/bundles/{bundle_id}/credentials`.